Lena has inherited a kiosk app for a chain of gyms, written in mid-2024. Every request goes to Claude 3 Haiku, and the only clue is a code comment saying "members won't wait." She wants to understand the reasoning before changing anything.

The choice fits what was true then about latency, the time a model takes to respond. As of the evaluation recorded in the Claude Cookbook's retrieval augmented generation guide, published July 2, 2024, Claude 3 Haiku was the Claude model with the fastest comparative latency. An app that prized quick replies had a clear reason to use it.

That ranking describes July 2024 and says nothing about models released later. The same evaluation's advice for latency-sensitive work was to assess models for the specific use case, balancing speed against needed capabilities, which Lena can do with real kiosk questions.